A case table sits below the variants on a custom hillclimb results page, the extra HTML page built beside `report.html` when a Claude app is improved round by round against an eval. It gives every eval case a single row and lines up the score of each variant (each tried version of the app) across that row, marking where scores rose and where they fell. The table is either sortable or grouped by `tags[0]`, a case's first tag, with a mean shown for each group.